After a merger, two delivery-dispatch systems run side by side, both written for Claude Sonnet 4.5. In early December 2026 the one on the Claude API fails on every request, while the one on Amazon Bedrock keeps writing driver notes. An engineer wonders whether the first has a broken key.

The difference is who operates the platform. Claude Sonnet 4.5 (`claude-sonnet-4-5-20250929`) was retired on November 30, 2026 on Anthropic-operated platforms, which include the Claude API. Amazon Bedrock is partner-operated and sets its own retirement schedule, and the model stayed available on Amazon Bedrock (`bedrock-runtime`) as a deprecated model.

Deprecated means still functional but no longer recommended, and deprecated models are likely to be less reliable than active ones. The Claude API system should move to `claude-sonnet-5-6`, the recommended replacement. The Bedrock team should check the `bedrock-runtime` model table and plan its own migration.